# Troubleshooting: a Claude API invite request that doesn't behave as expected

These checks apply to the Create Invite endpoint, which invites a user to an organization by email.

**The call fails and you suspect the request itself.** Confirm that it is a POST to `https://api.anthropic.com/v1/organizations/invites`, then compare your headers with the ones Anthropic's example request sends:

```
Content-Type: application/json
anthropic-version: 2026-10-21
Authorization: Bearer $ANTHROPIC_API_KEY
```

The API key travels in the `Authorization` header after the word `Bearer`. In curl, single quotes around that header stop the shell from substituting `$ANTHROPIC_API_KEY`, so use double quotes. The `anthropic-version` header is optional here.

**The call succeeded, but you can't tell whether the person has joined.** Read the invite's `status`. It takes one of four values: `accepted`, `deleted`, `expired` or `pending`. Anthropic's example response shows `"status": "pending"`. The `accepted_at` field gives the time of acceptance, or null.

**Sending the invite again returns a 400.** Look at `error.details.error_code` in the response body. The code `invite_already_exists` means a pending invite exists for that address, and the message names it. The code `already_member` means the address belongs to a user in the organization.

**New invites fail although membership looks below the cap.** The code `org_member_limit_exceeded` (400) means the organization reached the member limit that Anthropic set for it, and pending invites count toward that limit.